The CMS Coverage Connector, which gives Claude access to Medicare Part B coverage policies from the CMS Coverage Database, comes with a licensing notice on its Claude marketplace listing. Its server may return data governed by third-party license agreements, including those available at https://api.coverage.cms.gov/v1/metadata/license-agreement/. The notice states: "By connecting to this server, you understand and agree to abide by any applicable agreements."